A folder on Oluwaseun's laptop holds files named final, final2 and final-really, each a different set of instructions for the Claude-based FAQ assistant at his fitness studio. Launch is on Friday, and he can't remember which one worked best.

A prompt evaluation workflow, covered in the Claude Academy course on Claude with Amazon Bedrock, produces an objective score for each prompt version. Each version is merged with the test questions, sent to Claude, scored by a grader (typically 1 to 10 per response) and averaged. Scores can then be compared across iterations. In the course's example, prompt v1 scored 7.66 and prompt v2 scored 8.7.

Once his three files have scores, Oluwaseun has two options. He can use the version with the best performance for Friday's launch, or he can continue iterating, changing the prompt and rerunning the evaluation to find an even better approach.